**We run a mid-sized chain and I honestly can't tell where to begin with AI. Does Anthropic say anything about why this is so hard in retail?**

It does. Anthropic's "The enterprise AI transformation guide for retail" says the path to AI transformation remains unclear for many retail leaders, and it names four obstacles. Technology stacks are fragmented across e-commerce platforms, point-of-sale systems, inventory management, CRM (customer relationship management), and marketing automation. Seasonal swings in demand make ROI, the return on investment, difficult to predict. Automation sits in tension with the "human touch" in customer service. And it remains challenging to find talent that understands both retail operations and AI capabilities.